**I have a helper that maps Claude API failures to retry rules, in several languages. It misses failures sent as events during streaming. What should it key on?**

Key it on the error's type. An error event that arrives inside a stream carries the stream's own HTTP status of 200, or no status at all. It therefore never matches a status class (the 429 or 529 class, for example) or a class for a specific error code.

The SDKs expose `error.type` under these names:

| SDK | Accessor |
| --- | --- |
| Python, TypeScript, Ruby | `type` |
| C# | `Type` |
| Go | `Type()` |
| Java | `type()` |
| PHP | `getType()` |
| Rust | `error_type()` |

Catch the stream error first, then branch on that value.